# How to open an MCP App in Claude's side panel without a click

These steps are for an MCP App that already renders in Claude on the web or in Claude Desktop. They ask Claude to move a view (a rendered instance of the app's UI) into the side panel next to the conversation, with no action from the user.

**1. Set the preference on the server.** Find the content item for the view's `ui://` resource in the `resources/read` result, and add `preferredDisplayMode` with the value `fullscreen` under `_meta.ui`:

```json
{
  "uri": "ui://example/home",
  "mimeType": "text/html;profile=mcp-app",
  "text": "<!DOCTYPE html>...",
  "_meta": { "ui": { "preferredDisplayMode": "fullscreen" } }
}
```

**2. Return the item.** A server that uses the MCP Apps SDK returns this object in `contents` from the read callback that it passes to `registerAppResource()`.

**3. Test it.** Start a new conversation and ask Claude to open your app. The expected result is a view in the side panel whose `displayMode` is `fullscreen`. The side panel isn't available in every organization or conversation, so test where it is.

**What to expect**

Claude makes a single attempt to move the view. That attempt comes once the view has started and the tool call has returned without an error. Despite its value, the preference targets the side panel and doesn't open the view full screen.

**Portability**

`preferredDisplayMode` extends `_meta.ui`. Neither the MCP Apps specification nor the SDK's types include it, so don't count on other hosts reading the field. The location where you declare it can also change.